Rosa, a developer for a community theater, wrote a button that archives old ticket confirmations. She wants it to report how many it moved, to have the inbox refreshed and, on some runs, to offer a next step.

In the Claude Agent SDK email-agent demo, the TypeScript action handler that runs on click communicates its outcome by returning an `ActionResult`. Two fields are required: the boolean `success` and a human-readable `message`. Three are optional. `data` holds structured data, `refreshInbox` says whether to refresh the inbox after the action, and `suggestedActions` is an array of follow-up `ActionInstance` objects, which are templates filled in with parameters.

```typescript
return {
  success: true,
  message: "Archived 12 ticket confirmations",
  data: { archived: 12 },
  refreshInbox: true
};
```

On runs that call for a next step, Rosa adds `suggestedActions` to the same object.